Context slots are the `autoMode.environment` entries that describe an organization to Claude Code's auto mode classifier. There are twelve: Organization, Primary use of Claude Code, Cloud provider(s), Repository visibility, Internal sharing / snippet hosting, Org-specific CLIs, Secrets management, CI/CD deploy targets, Network posture, Host containment (Claude Code v2.1.257 or later), Protected deployment namespaces / environments, and Data retention / declassification. Each defaults to `None configured` or to a conservative assumption. Primary use defaults to software development, and Protected deployment namespaces / environments falls back to the Sensitive remote targets default until you name them.